**Q: I assumed the C# SDK for Claude would make me compare a type string on each part of the reply, the way the Python sample does. Is that the pattern?**

C# does it with a method instead. Claude's reply arrives as content blocks in `message.Content`, and each block offers `TryPickText`. Call `block.TryPickText(out var textBlock)`; when it returns true, the block is a text block and `textBlock.Text` has the words. With the Anthropic C# SDK and `Model.ClaudeOpus5_6`, the whole thing reads:

```csharp
using Anthropic;
using Anthropic.Models.Messages;

var client = new AnthropicClient();

var message = await client.Messages.Create(new MessageCreateParams
{
    Model = Model.ClaudeOpus5_6,
    MaxTokens = 1000,
    Messages = [new UserMessageParam { Content = "Why is the sky blue?" }],
});

foreach (var block in message.Content)
{
    if (block.TryPickText(out var textBlock))
    {
        Console.WriteLine(textBlock.Text);
    }
}
```

Read `textBlock.Text` only inside the `if`, where the call has returned true.